Claude Enterprise saw demand outpace supply at Jamf, according to Anthropic's case study. The company, which manages and secures Apple devices, assigned its first 1,000 licenses within four weeks, and a waitlist of more than 200 employees built up in days. At the time of the case study, Jamf was expanding to 2,000 licenses and had already passed its 2026 goal of 60% active usage across the organization.